Timing decides which key protects stored data on Claude Enterprise. Whatever was written earlier than the moment the organization's key became effective remains with Anthropic's key. Content indexed for search in that earlier period remains there as well until someone updates or deletes it, and key revocation won't lock it. Customer-managed encryption keys (CMEK) therefore don't apply retroactively, and a newly added key can need up to a day to take effect.